Motion is a plugin listed in the Claude marketplace on claude.com. It gives access to material that already exists in Motion: users can browse their existing Motion chats, read the messages in those chats, check the status of existing jobs, and retrieve saved video exports with fresh download links. The plugin does not make or change videos. According to its listing, creating and editing videos happens only in the Motion app at https://motion.so.